**Customer-billed Claude API requests suddenly started getting refused. What should I look at?**

With Linked billing (beta), the Claude API refuses a request when Anthropic can't charge the linked customer for it. Check the usual causes:

- **A spending ceiling was hit.** Either the customer reached the spend cap they set for your app, or their organization reached its monthly spend limit.
- **Credit is lacking.** The customer's account holds no credit that can pay for this request.
- **The link is gone.** The connection between the customer's Claude organization and their user profile has ended. Anthropic doesn't tell you when a customer unlinks, so confirm that they're still linked.